Not every Claude Enterprise MCP tunnel installation involves asking an Owner for a setup token. That 1-day or 7-day token exists so the setup component can manage the tunnel's certificate authorities, and one deployment choice removes the need for it. The same choice means certificate upkeep follows a different routine from the one for certificates that the setup component creates. The choice in question is running the tunnel with your own certificates.